For a task that involves a person's own calendar, email or docs, the place to ask Claude is their direct message (DM). There Claude can use the tools linked to that person's account, and its replies are visible to that person alone. A request made in a channel is different, because every member of the channel can read Claude's posts. Claude Tag offers both settings: open work in channels and private work in DMs.